An answer from the Claude API that breaks off early may have run into the token limit on the request. If so, the fix is a higher `max_tokens` setting or a switch to streaming. To confirm the cause, check why generation ended: `max_tokens` indicates the limit, `stop_sequence` indicates that a custom stop sequence was hit, and `end_turn` indicates that Claude finished naturally. All three are values of the response's `stop_reason` field.